**Q: Planning our preserved-thinking migration on the Claude API. Header only, or header plus `drop_block`? I can't tell which one is "right".**

Each answers a different question. Preserved thinking invalidates thinking blocks that follow an edit to earlier history, and the beta header `thinking-binding-controls-2026-08-01` lets you look at that in two ways.

To locate edits in production traffic, send just the header. Enforcement isn't turned on, the model's input is unchanged, and requests that get no error list failing blocks as `thinking_mismatch_allowed`. That is the zero-risk option.

To learn what enforcement costs, run a test slice with the header and the field:

```json
"thinking": {"type": "adaptive", "block_binding": {"prefix_mismatch_behavior": "drop_block"}}
```

The field opts that request into enforcement, so mismatched blocks really are removed.